**Switching an agent to Claude Opus 5.6 from Python**

To put an existing Claude Managed Agents (beta) agent on `claude-opus-5-6`, first retrieve the agent so that you have its ID, current version, and settings. Decide on an effort level, and decide whether to keep an inference geo pin, which fixes where inference runs. Then pass everything in one Python SDK request:

```python
updated_agent = client.beta.agents.update(
    agent.id,
    version=agent.version,
    model={"id": "claude-opus-5-6", "effort": "medium", "inference_geo": "us"},
)
```

The `"medium"` and `"us"` values are examples to adjust or remove. The method that performs the switch is `client.beta.agents.update()`, called with `agent.version` from the retrieved agent.